Enabling fast mode with `/fast` in Claude Code has three visible results. A confirmation message reads "Fast mode ON". A small `↯` icon appears next to the prompt and stays while fast mode is active. On the Anthropic API, Claude Code also switches you from most models that lack fast mode to Opus 5.5 by default. Fast mode itself is the configuration that speeds up supported models at a higher cost per token.